Three messages arrive on the same afternoon for the developer of a crane-rental quoting tool that uses Claude in Microsoft Foundry. Operations asks whether failures have increased. A salesperson wants to know what happened with one particular quote. The owner asks what next month will cost. The developer considers building a custom reporting database.

Azure already provides monitoring and logging for Claude usage, with a service for each question:

| Question | Azure service | What it does |
| --- | --- | --- |
| Are failures up? | Azure Monitor | Tracks API usage, latency and error rates |
| What happened in that request? | Azure Log Analytics | Queries and analyzes request/response logs |
| What will it cost? | Cost Management | Monitors and forecasts costs associated with Claude usage |

Azure's logging services are configured within the customer's Azure subscription. Anthropic recommends logging activity on at least a 30-day rolling basis.